**Why a credential wrapper turns away bot and agent sessions**

Bot and agent sessions get refused by a Claude Code self-hosted wrapper script that insists on a human creator. These sessions are created by an organization service identity, and their session JWT marks them differently from sessions a person starts. Operators whose self-hosted environment (a public beta on Team and Enterprise plans) serves them should choose deliberately between exiting and falling back to a default credential. The marker is the prefix of the `act.sub` claim: `agent:` for a service identity and `user:` for a human.